A deputy general counsel preparing a board report wants a view of live disputes only. She also expects to look up a supplier case that ended last year, and she wonders whether finished cases should be deleted to keep the report tidy.

In the Litigation Counsel Plugin (litigation-legal) from Anthropic's claude-for-legal repository, no deletion is needed. The file `_log.yaml`, kept in the `matters/` folder with one entry per matter, is the source of truth for portfolio state, and the plugin's README advises keeping it clean. Closed matters stay in `_log.yaml`, where they serve as searchable history.

For the report she runs the rollup command:

```
/portfolio-status
```

By default it filters closed matters out of active rollups. The supplier case remains in the log for later searching while the active summary leaves it out.